The `pr_review_crew` recipe in the Claude Cookbooks contains its pull request agents with three mechanisms: hooks, auto mode and a jail. A `PreToolUse` hook refuses two kinds of action, namely reads outside the session's folders and edits to tests. Auto mode reviews the riskier calls. The jail is a bubblewrap environment in which every command runs.